**`append()` failures in a `SessionStore`**

`append()` is the `SessionStore` method through which the TypeScript Claude Agent SDK writes transcript entries to an external store such as S3, Redis or Postgres. When it fails, the failure is logged and surfaced as a stream error message, and the conversation carries on unblocked. Because the agent keeps working, a production deployment should monitor for these errors, or gaps in the mirrored transcript can go unnoticed.